**Fetch Tools and Find Tools in the Close MCP Server: A Comparison**

The Close MCP server connects Close CRM to Claude through the Model Context Protocol (MCP). Its Claude marketplace listing calls it a secure, standardized interface for directly accessing and interacting with Close data, and says that it lets Claude use Close as a trusted system of record. The two largest groups in its tool list are nine tools whose names begin with `fetch_` and eight whose names begin with `find_`.

Six subjects have a tool in both groups. In each pair, the find name is a plural form of the fetch name.

| Subject | Fetch tool | Find tool |
|---|---|---|
| Email templates | `fetch_email_template` | `find_email_templates` |
| SMS templates | `fetch_sms_template` | `find_sms_templates` |
| Lead smart views | `fetch_lead_smart_view` | `find_lead_smart_views` |
| Lead statuses | `fetch_lead_status` | `find_lead_statuses` |
| Opportunities | `fetch_opportunity` | `find_opportunities` |
| Pipelines and opportunity statuses | `fetch_pipeline_and_opportunity_statuses` | `find_pipelines_and_opportunity_statuses` |

The last pair is easy to misspell, since the names differ by one letter after the prefix: the fetch tool has `pipeline` and the find tool has `pipelines`.

Three fetch tools have no find tool with a directly matching name. They are `fetch_contact`, `fetch_lead` and `fetch_opportunity_status`. In the other direction, `find_scheduling_links` and `find_workflows` appear only in the find group, and the list contains no fetch tool named for scheduling links or workflows.